**Do tool approvals in Claude Managed Agents need a separate endpoint or callback? I already loop over the event stream in TypeScript.**

That loop is where approvals happen. When a tool-use event has `evaluated_permission === 'ask'`, reply through `events.send()`:

```ts
for await (const event of stream) {
  if (
    (event.type === 'agent.tool_use' || event.type === 'agent.mcp_tool_use' || event.type === 'agent.custom_tool_use') &&
    event.evaluated_permission === 'ask'
  ) {
    await client.beta.sessions.events.send(session.id, {
      events: [{
        type: 'user.tool_confirmation',
        tool_use_id: event.id,
        result: (await approve(event)) ? 'allow' : 'deny',
      }],
    })
  }
}
```

You write `approve()` yourself. It can put the question to a person or apply a rule of your own, and it should deny when nobody is attending. Note that `tool_use_id` takes `event.id`, typically `sevt_...`, and not a `toolu_...` ID.